`evaluated_permission` has SDK-specific names in Claude Managed Agents (beta). The Java and PHP SDKs call it `evaluatedPermission`, and the C# and Go SDKs call it `EvaluatedPermission`. The field belongs to a tool call, and the value `ask` marks a call that your client has to answer. For a subagent's call, send the answer when that call's event arrives on the primary stream, the session-level event stream.